**Design note: where Claude Code executes when you use claude.ai/code**

Our team kept assuming that anything opened at claude.ai/code runs in the cloud. That assumption is wrong, because two different features share that interface.

A cloud session does execute on cloud infrastructure, Anthropic-managed unless configured otherwise. A Remote Control session executes on the developer's own machine, and the web page is only a window into it. For us the practical result is that the MCP servers, tools, and project configuration set up locally remain usable under Remote Control.

**Turning on Remote Control.** A developer runs one of these:

```
claude remote-control
```

```
/remote-control
```

Claude then runs on that machine in the CLI, Desktop, or VS Code, and the developer can start or drive a session from claude.ai/code or the Claude mobile app. We use it for what it does best, which is steering in-progress work from a second device. Remote Control needs a Pro, Max, Ultra, Team, or Enterprise subscription and does not support API keys. On Team and Enterprise, an Owner first enables the toggle in Claude Code admin settings. The computer must stay on and the `claude` process must keep running.

**Mixing both locations.** A Claude Code project does not force a single choice. Project threads run in the cloud, and when a developer asks for a thread on their computer, the project runs that thread there by way of Remote Control.